**Adjusting one ability of a recipe-site assistant**

A cooking website's agent reformats recipe files. It has the whole built-in set of abilities, and the developer wants to switch off shell commands while leaving the rest alone.

In Claude Managed Agents (beta), the `agent_toolset_20260401` entry takes a `configs` array, spelled `Configs` in the C# and Go SDKs. The array disables specific tools or overrides their settings. Each entry points at one tool through `name`, whose value is a built-in tool name such as `bash` or `web_fetch`. An entry may also carry an optional `type` field holding the same value:

```json
{
  "type": "agent_toolset_20260401",
  "configs": [
    { "name": "bash", "type": "bash", "enabled": false }
  ]
}
```

Leaving out the inner `type` is valid too, since the server infers it from `name`. C# and Go spell these fields `Name` and `Type`.